**Dictation in the Claude Science desktop app**

Dictation in the Claude Science desktop app streams audio to Anthropic's speech-to-text service, and only while a member is dictating. From version 0.1.75, dictation doesn't start if the app can't use that service. Before version 0.1.75, in a browser such as Chrome or Edge, the app fell back to the browser's built-in speech recognition when the service couldn't be used, and the browser's vendor then processed the audio.